Before he books a goal-setting meeting, a program manager wants to know whether his company is ready to begin at all. "The path to an AI-native SDLC", Anthropic's December 17, 2026 article on the software development lifecycle, says an organization is ready for Step 1 (agreeing on targets) when six statements are true for at least one team:

1. The team uses Claude Code on real work every week.
2. Agents can read and check the codebase and ticket systems.
3. Claude Code sessions export telemetry to a system that is already monitored.
4. Limits are set on what agents can reach.
5. The team is set up technically for success.
6. A directly responsible individual (DRI) or a specific team owns the rollout, and a senior leader has agreed to champion the initiative.

One qualifying team is enough, so he can check his strongest candidate first.